**Q: Zoom's Probe SDK does its checks on a server somewhere, right? I assumed the browser only displays the results.**

No, it runs in the user's browser. The architecture model in the probe-sdk skill of the Zoom plugin for Claude (partner-built, in the anthropics/knowledge-work-plugins repository) places the Probe SDK, with its `Prober` and `Reporter` classes, inside the browser. From there it works through three parts. Media APIs handle permissions and devices. The renderer path is a video tag, WebGL, WebGL2 or WebGPU. The network probing runtime consists of JS/WASM (JavaScript and WebAssembly) plus a domain endpoint. The model therefore includes an endpoint for network probing, but the SDK itself sits on the browser side.